**Q: I remember that Fable models never accept an Opus advisor. A pull request pairs `claude-fable-5` with `claude-opus-5-5`. Should I block it?**

Let it through, because that pair is valid. The restriction you recall applies to later versions only. In the advisor tool (beta), a Claude Fable 5 or Claude Mythos 5 executor (the top-level model doing the task) accepts three Opus advisors: `claude-opus-5-6`, `claude-opus-5-5` and `claude-opus-5`. It also accepts the Mythos and Fable models at versions 5.2, 5.1 and 5, for nine in total.

Fable and Mythos executors at 5.1 and 5.2 accept no Opus advisor at all. If someone later changes the executor to `claude-fable-5-1` and leaves the Opus advisor in the tool definition, the request will fail with a `400 invalid_request_error`.